**Q: I'm about to switch our app to Claude Sonnet 5.6. What's the very first thing to do, and what's the last thing before go-live?**

Begin by changing the model ID to `claude-sonnet-5-6`. At the same time, confirm that everything between your code and the model supports it: your platform, your deployment, your region, your SDK, and any gateway you route through.

The final step is to test in a development environment before you switch production traffic. Both steps apply to Messages API code whichever model you are leaving: Claude Sonnet 5.5, Sonnet 5, Sonnet 4.6, Sonnet 4.5, Sonnet 4, Haiku 5.5, or Haiku 4.5. The steps in between vary with the starting model.